Classifier refusals on Claude Platform can cost money and always use rate limit capacity. A refusal is the response returned when a safety classifier declines a request. One that stops a response partway through is billed. Refusals in certain categories are billed even when they arrive before any output. Separately from billing, each refused request counts against your rate limits, and that holds for billed and unbilled refusals alike.